Labels such as `~~chat:` and `~~email:` mark the source of items in search output, and they are there on purpose. Each one is a dynamic category marker, meaning that it resolves to whichever tool is connected for that category. This labeling belongs to the Enterprise Search plugin in the anthropics/knowledge-work-plugins repository, which relies heavily on `~~category` references of this kind to label sources.